**Q: Can channel members open up the steps Claude took with my email, or just the final reply?**

They can read what Claude posts, but they can't open the underlying work. In Claude Tag (Claude in Slack), email you added to your own claude.ai account is a personal connector. When you approve a task in a Slack channel that uses a personal connector, Claude's detailed work on it lives in a session that only you can open. The results Claude posts back to the thread are different: everyone in the channel can read those, like any other work Claude does there.